A staff-offboarding bot at an architecture firm has been calling the firm's Claude Enterprise organization without trouble. The developer adds a call to another endpoint, and that one comes back `403 Forbidden`. His logger records only the status code, so he starts guessing at causes.

One cause to check is a missing scope. Scopes are the permissions on an Enterprise Admin API key, the credential for managing a Claude Enterprise organization. When an Admin API key lacks a scope that an endpoint needs, the call fails with `403 Forbidden`, and the error message names the scopes that the endpoint accepts. Logging that message lets him compare the named scopes with those on his key.

Scopes can't be added to an existing Enterprise Admin API key. If one is missing, the fix is a new key with the full list, after which he switches the bot over and deletes the old key.